A developer who wants to run Voyage AI embedding models through AWS follows a two-step path: subscribe to the model package, then deploy it. These models turn text into numerical vectors, and they are listed on AWS Marketplace. The procedure is laid out in `third_party/VoyageAI/how_to_create_embeddings.md`, the embeddings guide in Anthropic's anthropics/claude-cookbooks GitHub repository, which names Voyage AI as Anthropic's preferred provider for text embeddings.